A wait tool belongs in the toolset of a Claude Fable 5.1 lead agent whose subagents run without blocking it. The lead, meaning the agent that delegates coding work, calls this tool when it wants to wait for a subagent's result. It is separate from the tool that starts a subagent, which returns immediately. With two tools, launching a subagent and waiting for its output are two distinct actions for the lead.